**Q: I try to keep system prompts minimal. With workflows enabled on my Managed Agents agent, can I skip mentioning runs and let it figure things out?**

Keep it short, but don't skip this line. Enabling `workflows` in the `multiagent_20261001` block gives a Claude Managed Agents (beta) agent the ability to start a dynamic workflow run, and the agent should also be prompted to use that ability. So the system prompt always includes a line on when to start one. A research agent might get:

```text
When you're asked to check many sources, start a workflow run that reads them in parallel and combines the findings. Check one or two sources yourself, without a run.
```

Avoid overcorrecting to "always use a workflow run." Every agent in a run uses tokens, so reserve runs for tasks that need them, and set a session budget.